While planning a team offsite with Claude, an office manager named Sam is shown a few budget ranges to pick from at the bottom of the chat. None matches his situation: money is tight for lodging but flexible for food. He hesitates, thinking he must pick one to continue.

He doesn't have to. The clickable choices are Claude's interactive inputs, the multiple choice, multi-select and ranking options that Claude may offer when it needs more information before responding. Using them is optional.

Sam can ignore the options and type his answer in the chat as usual, for example: "Keep the hotel cheap, but we can spend more on meals." Clicking or tapping is there for when a listed option fits, and typing remains available whenever Claude presents interactive content.